Self-hosted worker monitoring and stopping in Claude Managed Agents has beta status and uses the header `managed-agents-2026-04-01`. It is offered in beta on the Claude API, Claude Platform on AWS, and Claude Models on Google Cloud (Anthropic managed). Managed Agents is not eligible for zero data retention (ZDR), except for self-hosted Managed Agents under Legacy ZDR. Sessions are stateful resources, so their transcripts persist until you delete them.